**Q: I've sat through plenty of standards calls with ten minutes per item and a timekeeper. Does the MCP Financial Services Interest Group run its meetings that way?**

It doesn't. The Financial Services Interest Group (FSIG) of the Model Context Protocol (MCP) community uses a lightweight, community-driven agenda with no fixed time allocations. Some prompts recur, and they may include:

- introductions and ways to get involved
- shared problems
- existing approaches using MCP primitives
- relevant work in Working Groups (WGs) and Interest Groups (IGs)
- follow-ups

These are possible prompts, so a given meeting need not cover all of them. The meeting as a whole is initially monthly and runs up to 60 minutes, and within that hour individual items have no set slots. Anyone can suggest topics beforehand in the `#financial-services-ig` Discord channel.